Monthly headcount, employee growth, job functions and seniority levels each have a tool named for them in one Claude marketplace plugin: `get_monthly_headcount`, `analyze_employee_growth`, `breakdown_by_job_function` and `analyze_seniority_levels`. Two more tools, `find_companies` and `get_company_subsidiaries`, are named for company search and subsidiaries, bringing the total to six. The plugin that lists this set is Aura, described on the marketplace as offering company intelligence and workforce analytics.